**Update Slack Channel and group direct messages**

Update Slack Channel is the beta Claude API endpoint that changes the Claude Tag settings stored by a Slack channel, at `POST /v1/organizations/claude_tag/slack_channels/{id}`. It does not work on a Slack group direct message. That kind of conversation takes no Claude Tag settings, so a call aimed at one returns HTTP status 400.